A computer use agent can reason about the screen, plan several steps ahead, and correct itself before a click or keystroke is committed. Anthropic's article "Best practices for computer and browser use with Claude" (May 13, 2026), written for the Claude 4.6 family and Claude Opus 4.7, describes a setting that allows this without the developer fixing a thinking token budget by hand. Claude instead judges how complex each request is and decides dynamically whether to use extended thinking and how much. The setting is called adaptive thinking.